**If we revoke the old MCP tunnel CA, there's a grace period for installs still using it, I assume?**

There is none. In Claude Enterprise MCP tunnels, once a certificate authority (CA) is revoked, requests fail immediately on every install that still uses it. They keep failing until an Owner adds the CA again or you replace it.

When removing one install, work from the CA fingerprints that you recorded beforehand. Leave each CA recorded for a remaining install or an added Docker Compose host. Leave, too, any new CA that one of them has yet to move to. Only the departing install's other fingerprints go to the Owner, who matches and revokes them under **Certificates**.